**Sticky turns hide the hand-off, so look in `usage`**

Sticky turns in the Claude API's refusal-fallbacks beta come back without any `fallback` block in `content`, which makes those blocks an incomplete test of who served a turn. A dependable test has two parts. First confirm that `stop_reason` is not `"refusal"`, because that value on the final response shows the whole chain declined, fallback model included. Then look through `usage.iterations` for an entry whose type is `fallback_message`.

```bash
echo "$response" | jq -r '.stop_reason'
echo "$response" | jq -e '[.usage.iterations[]? | select(.type == "fallback_message")] | length > 0'
```